A GitHub repository mounted on a Claude Managed Agents (beta) session lands at `/workspace/<repo-name>` unless the request says otherwise. The Python resource below names no location, so that default applies. Choosing a different one means adding the optional `mount_path` field, which is `mountPath` in the Java and PHP SDKs and `MountPath` in the C# and Go SDKs.

```python
{
    "type": "github_repository",
    "url": "https://github.com/org/repo",
    "authorization_token": "ghp_your_github_token",
}
```